**Q: I'm new to design and can't name many fonts. Is there a ready list I can hand Claude for different kinds of sites?**

There is one in the typography-only prompt of the Claude Cookbook guide "Prompting for frontend aesthetics" (October 21, 2025). That prompt is font guidance appended to the system prompt, and the guide's Python notebook sends it to `claude-sonnet-5-5`. It groups its "impact choices" by style:

| Style | Fonts |
|---|---|
| Code aesthetic | JetBrains Mono, Fira Code, Space Grotesk |
| Editorial | Playfair Display, Crimson Pro, Fraunces |
| Startup | Clash Display, Satoshi, Cabinet Grotesk |
| Technical | IBM Plex family, Source Sans 3 |
| Distinctive | Bricolage Grotesque, Obviously, Newsreader |

Note that Space Grotesk appears here under code aesthetic, while the guide's full aesthetics prompt names it as an example of a common choice that repeats across generations.